Someone who prefers a Sonnet or Haiku model and wants to append `role` `"system"` messages later in a conversation meets the same short menu on both Microsoft Foundry hosting options (Anthropic and Azure), on Claude Models on Google Cloud (Google managed), on Claude Platform on AWS, and on Amazon Bedrock (bedrock-runtime), where InvokeModel is required. For mid-conversation system messages, the Sonnet choices there are Claude Sonnet 5.5 and Claude Sonnet 5.6, and the sole Haiku choice is Claude Haiku 5.5.